**If I skip Secrets when updating owner references, is there a catch? The cluster's admission policy won't allow those patches during our Managed Agents `v1beta1` move.**

Skipping them is the supported route, and it creates a recurring chore. In step 6 of the self-hosted Claude Managed Agents move to `v1beta1` on GKE, omit `secrets,` from the loop:

```bash
for object in $(kubectl -n cma get pvc,pods,services -o jsonpath='{range .items[?(@.metadata.ownerReferences[0].apiVersion=="agents.x-k8s.io/v1alpha1")]}{.kind}/{.metadata.name} {end}'); do
  kubectl -n cma patch "$object" --type=json -p '[{"op":"replace","path":"/metadata/ownerReferences/0/apiVersion","value":"agents.x-k8s.io/v1beta1"}]'
done
```

From then on, whenever a sandbox from before the move is deleted, delete the Secrets whose names start with `<sandbox-name>-nonce` yourself. Miss that cleanup, and the sandbox's session can't get a new sandbox.